The `←` key, which moves a Claude Code session to the background, changed its behavior in version 2.1.296 (October 9, 2026). If a turn or a `!` command is started while the session is making that move, Claude Code now stops it. Before this release, such work was allowed to finish out of sight.